**A coworker who took Claude 101 keeps mentioning "AI Fluency." Is that just a fancy term for writing good prompts?**

It is broader than a single skill. In Claude 101, a Claude Academy course, AI Fluency encompasses four competencies:

- Delegation
- Description
- Discernment
- Diligence

All four names begin with the letter D, which makes the set easy to remember. The course presents them as part of getting better results from Claude, Anthropic's AI assistant, alongside the habit of iterating on first responses and fixing generic output or a wrong tone with more specific context. When your coworker uses the term, they are referring to these four competencies together.